One Claude model appears in Amazon Bedrock's list for answering with thinking off yet is absent from the list for Microsoft Foundry (hosted on Azure). Foundry users can reach the feature for it only in the Anthropic-hosted form. It also runs with thinking off via the Messages API on bedrock-runtime, Claude Platform on AWS, the Claude API, and Claude Models on Google Cloud, whether Anthropic managed or Google managed. The model is Claude Opus 4.7.